Desktop extensions can go on working on a managed computer even after an Enterprise organization turns on **Block all desktop extensions**, the beta control for Claude Desktop 4.29.0 or later. The reason is a device key, a per-computer setting from a device management tool, which determines whether extensions work if it was already set there, including with the value `true`. That key is `isDesktopExtensionEnabled`. It doesn't bring the extension directory back, since the directory remains hidden unless a second key, `isDesktopExtensionDirectoryEnabled`, is `true` as well.